**How does the breakdown-to-next-report skill keep its numbers honest? I've seen plenty of summaries where the count at the end doesn't match the count in the middle.**

This Claude for Manufacturing skill requires a figures block, following `../../shared/computed-figures.md`. The block covers how many maintenance records the asset has, how many of them carried usable notes, and how many downtime events and minutes there are. Each figure must be printed from a query run in the current session and listed alongside that query, and the prose must quote the figure instead of retyping it. The skill gives the problem you describe as its reason: a chain summary is where a count most often drifts from the step that produced it.